A pub-quiz host bot on Claude Fable 5.1 must not give away answers early. Its code tacks a warning onto the newest message and strips it out again on the following turn.

Injecting and removing a reminder this way edits earlier turns. It fails the Claude API's prefix check, which passes thinking blocks only when everything before them is unchanged, and it invalidates the prompt cache from the changed point onward.

Per-turn reminders belong in turn-scoped system messages, a beta feature that needs the header `mid-conversation-system-clear-at-2026-08-21`. In Python, the reminder follows the user message:

```python
messages.append({"role": "user", "content": guess})
messages.append(
    {
        "role": "system",
        "content": "Do not reveal the answer yet.",
        "clear_at": "next_user_message",
    }
)
```

Once a later user message exists, the API clears the earlier copies. They stay in the array unchanged, the model does not see them, and they cost no input tokens.